**Both web tools come back empty**

If `web_search` and `web_fetch` return nothing at all in a `limited` Claude Managed Agents (beta) environment, check whether the environment lists any hosts, because an empty list silences both. Adding hosts restores pages and results from those hosts only, even for a tool that has no domain list of its own. Each addition has a cost: code running in the sandbox can reach the new host too. The list in question is `allowed_hosts` (Java and PHP `allowedHosts`, C# and Go `AllowedHosts`).